Can an agent that keeps replying during long tool calls ever qualify for zero data retention (ZDR)? In Claude Managed Agents, where this behavior comes from the beta feature async tools, the answer is yes in one situation and no in all others. The exception is narrow, since it concerns ZDR alone and leaves the "Not eligible" HIPAA status unchanged. Both parts of the condition must hold: the deployment is self-hosted Managed Agents, and it falls under Legacy ZDR.